**Saving an access key to disk so Claude Code can reach Amazon Bedrock**

A developer who holds an IAM user's access key and wants it kept in a profile, not only in the current shell, can have the AWS CLI save it. The saved key lands in `~/.aws/credentials` under the profile named `default`, a location that Claude Code's AWS credential chain reads when calling Amazon Bedrock. Have the key ID, the secret key and a default region ready, since the prompts ask for each. Keep in mind that AWS cautions against IAM user keys for real data or purpose-built software. The command is:

```bash
aws configure
```